Notes that Claude for Outlook saves for later conversations stay on the user's device in a scratchpad, yet they can also reach the organization's custom OpenTelemetry collector, possibly with other people's names and email addresses. Emails Claude drafts can arrive there too, with the body plus any recipients and subject it set, as can drafted meeting invitations with title, attendees, time, location, and body. The Claude for M365 add-in records each of these as a tool input.